"OAuth endpoints and parameters" is the Claude Platform reference for what signing in with Claude (beta) has in common with Linked billing. It covers the endpoints, client authentication, token requests, lifetimes and redirect URI rules that the two features share. Sign-in also has values and rules of its own. If one of those conflicts with the shared reference, a sign-in request follows the sign-in-specific rule.